A procurement officer has Claude look for new tender announcements every weekday. On Monday and Tuesday a desktop alert appeared, but on Wednesday there was none, and he suspects that the job has broken.

Silence doesn't have to mean failure for a scheduled task, a prompt saved with a schedule, in Claude Desktop on third-party (3P). Unless the user has turned notifications off, the app sends a desktop notification when a run finishes, fails, waits for the user, or can't start. There is one exception: when a recurring task's run finds nothing new, Claude can end the run without a notification.

If his notifications are still on, a quiet Wednesday may mean that no new tenders turned up. To confirm, he opens the **Scheduled** page or the task's page, which shows the status of the latest run.